An architecture lecturer wants to show students how an old wooden hall was put together, stage by stage, but has only scattered drawings and photographs. Tekton, which won first place at Anthropic's Claude Opus 4.8 Build Day hackathon in June 2026, was built to do this kind of job. It is a 3D reconstruction platform for historic buildings. The user gives Tekton a historical building, and Claude researches it, pulling together schematics, construction documents, photographs and diagrams. From that material it assembles a 3D model across 339 incremental construction states. Holly Tang and Austin Burgess created the project in response to a specific loss: when a historic wooden building burns, centuries of craftsmanship can disappear with it.